**First time doing this. An MCP server needs me to bring my own OAuth app for Claude Code. What's the order of steps?**

There are three. First, create an app in the server's developer portal and note the client ID and client secret. If the form asks for a redirect URI, choose any available port and enter `http://localhost:PORT/callback` with it. Second, add the HTTP or SSE server with those credentials, setting the callback port to the port in that URI. Run `claude mcp remove <name>` beforehand if the server was already added.

```bash
claude mcp add --transport http \
  --client-id your-client-id --client-secret --callback-port 8080 \
  my-server https://mcp.example.com/mcp
```

Third, run `/mcp` in Claude Code and follow the login flow in your browser.